**Record files and `mcpb/` under the plugins root**

`installed_plugins.json` is Claude Code's record of the plugins it has installed, and `known_marketplaces.json` is its record of the marketplaces it has fetched. A marketplace hosted on claude.ai is recorded in `known_marketplaces_claudeai.json` instead. `flagged-plugins.json` lists plugins that Claude Code flagged as removed because their marketplace delisted them. The `mcpb/` folder, which requires v2.1.324 or later, holds files extracted from the MCP bundles that plugins declare. All of these sit under the plugins root, `~/.claude/plugins` unless `CLAUDE_CODE_PLUGIN_CACHE_DIR` is set.